**Assumptions that don't hold inside a workflow run**

A dynamic workflow run in Claude Managed Agents (beta) is a job that an agent plans as a workflow and spreads over many agents. Developers often bring three assumptions to it, and each needs correcting.

**Assumption: the agents know what day it is.** A run's agents know neither the date nor the time. A run that sorts support contracts into "expired" and "active" has to be handed the date. The system prompt can arrange it: "Take the current time inside the workflow and give the date and time to every agent." Today the workflow can read a clock in UTC, so the session's agent needs no `bash` tool for this. The API makes no promise about that clock.

**Assumption: one agent per item scales to any size.** A run has a limit of 1,000. A prompt that asks for one agent per item and a reviewer for each item roughly doubles the number of agents, so 550 contracts already imply about 1,100. Whenever a job with reviews could exceed the limit, the prompt should have each agent take several items.

**Assumption: if reviewers help a run, they belong everywhere.** The reviewing step is advice about the many items of a run. An agent that answers one question at a time, such as a tutoring solver or a support agent, still produces each answer on its own, without checker, voter or auditor agents and without a second model call, because every extra pass multiplies the cost of every answer. A check in application code that calls no model is allowed, and a checker that the user explicitly requests can be built.